A front-end developer at a furniture retailer has added shared browsing so that support agents can view a web page alongside a shopper. It worked on her laptop, but it fails on the staging site, where the browser applies stricter security rules.

The Cobrowse SDK skill in the partner-built Zoom plugin for Claude, kept in Anthropic's knowledge-work-plugins GitHub repository, has a troubleshooting page called "CORS and CSP". CSP is the Content Security Policy, the rules that say which domains a page may load from, and CORS concerns requests between different origins. For browser integrations, it gives three checks:

1. Allow the required Zoom domains in the CSP.
2. Avoid blocking the origins that serve the SDK and its scripts.
3. Validate iframe embedding and cross-origin constraints.

She goes through staging's settings against each item. The page also links to the Get Started guides.